**One of my MCP servers is open and needs no login at all. Must I store a dummy token in the vault so the agent will connect?**

No dummy token is needed. Claude Managed Agents (beta) looks through the session's vaults for a credential whose `mcp_server_url` matches the server. When none matches, it still attempts the connection, without authentication, which is what an open server accepts.

The fallback works against you with protected servers. If a server does require authentication and no credential matches its URL, the unauthenticated attempt goes ahead and errors. When you see that error, check that the right vault is in `vault_ids` and that the credential's `mcp_server_url` matches the server the agent connects to.